**What a custom category file does not need to repeat**

Five areas are covered before any customization, so a file of custom categories should complement them and avoid duplicating them. SQL injection, command injection, XXE and similar issues belong to Input Validation. The other four are Authentication & Authorization, Crypto & Secrets Management, Injection & Code Execution, and Data Exposure. Together they make up the default scan of the Claude Code Security Reviewer Action (anthropics/claude-code-security-review).